A company with a Microsoft Azure commitment can have its use of Claude models count against that commitment, provided it is an eligible customer with a Microsoft Enterprise Agreement. Charges arrive on one consolidated invoice. Anthropic described these billing terms when it announced the general availability of Claude in Microsoft Foundry.